**Q: Running cma-dispatcher in direct mode. How big is `/workspace` for each session, and can I skip the volume to save storage?**

On the direct path (`-claim-mode direct`), where `cma-dispatcher` creates each Claude Managed Agents session's Sandbox with no SandboxClaim, every session gets a `/workspace` claim sized by `-workspace-claim-size`, which defaults to `10Gi`. The flag `-workspace-storage-class` picks that claim's StorageClass, and when it is empty the cluster default applies. You can skip the volume by setting the size to `0`:

```sh
CMA_DISPATCHER_WORKSPACE_CLAIM_SIZE=0
```

`/workspace` is then backed by an emptyDir, which a suspend discards, so the session's files there are lost when the sandbox is suspended. Both settings apply to the direct path.